A general counsel at a mid-sized logistics company runs a small legal department and has started using Claude for daily work. She wants to know whether the software that her team uses for contracts can be reached from inside Claude.

If that software is Chamelio, it can. Chamelio describes itself as an AI-native intelligence platform for in-house legal teams, and it is listed on the Claude marketplace with a connector. The listing sums up the connector's job in one line: "Search contracts, track and start legal workflows, and ask Chamelio's AI legal agent." She would find the listing on the marketplace and use its "Add to Claude" link. Before the connector works for her team, the company's Chamelio admin has to turn on Chamelio's MCP feature.